**Letting a project's threads reach your repositories**

For Claude to work on your code from a project, your GitHub account must be connected, an app must hold a grant for the repositories involved, and SSO must be authorized wherever a GitHub organization enforces it. The app is the Claude GitHub App, found at github.com/apps/claude. People new to claude.ai/code are guided through the account connection on their first visit. Together these three pieces make up GitHub access setup for Projects in Claude Code, a public beta feature for the Pro, Max, Ultra, Team, and Enterprise plans.